**Choosing the pace of Claude Code's maintenance routine**

Maintenance in a Claude Code session can run at a steady cadence or at a pace Claude sets. For a fixed schedule, give `/loop` an interval and no prompt, as in `/loop 15m`. To let Claude pick each delay, type `/loop` alone. Both forms run the built-in maintenance prompt (unfinished work, pull request care, cleanup), or your `loop.md` when you have one. With feature-flag fetching turned off, or on Amazon Bedrock, Claude Platform on AWS, Google Cloud's Agent Platform or Microsoft Foundry, the built-in prompt and Claude-chosen intervals both need v2.1.248 or later.